# Worked example: a new scheduled task on Claude Desktop v19.56994.1

An analyst works in a third-party (3P) deployment of Claude Desktop that has updated to v19.56994.1 (2026-12-22). The admin has set `autoModeEnabled` to `true`, has `builtinBrowserEnabled` on, and has turned on file transfers with a managed MCP server. The analyst wants a task that reads a wide dashboard page and sends a data file to that server.

**Drafting.** The analyst starts typing a trial task and then leaves without sending it. Since this release, Claude Code can start in a task while a person types, as it does in the Code tab. Plugin hooks, an AWS profile's `credential_process`, and the `otlpHeadersHelper` script may therefore have run already.

**The mode.** The analyst then creates the scheduled task. Because `autoModeEnabled` is `true`, it starts in Auto mode, where a safety check decides on most actions in place of a person. Projects with a main chat start the same way. Had the analyst picked a mode, the task would have kept it.

**The page.** Claude takes pictures of the dashboard in the built-in browser. The release made these pictures larger so that Claude reads small text better. This page is wide, so its pictures use more tokens, which the model provider bills.

**The file.** Nothing is transferred until a user approves. Claude asks once per server before the first file it sends, and once before the first file it saves. A 450 MB file fits in both directions, since Claude can send up to 499 MB and save up to 500 MB.